To confirm that an incoming JWT from Claude Managed Agents is a workload authorization grant (beta) and is addressed to your authorization server, run two checks before issuing a token. Look for `oauth-wag+jwt` in the header field `typ`. Then compare your authorization server's issuer URL with the audience claim, `aud`: an exact string passes and so does a one-item array, while an array holding additional audiences fails.